`--renew-before` set to `720h` makes certificate renewal conditional for Claude Platform MCP tunnels (research preview). Add it to the setup component's `renew-cert` command in a programmatic-access Docker Compose deployment, and the command does nothing while the server certificate still has more than 30 days of validity. That makes the command safe to run on a fixed schedule.

```bash
docker compose run --rm setup renew-cert --output=dir:/data --renew-before=720h
```